**The MCP Root data type**

A Root in the Model Context Protocol (MCP) describes one filesystem location a client exposes to a server. Its `uri` field is the root's unique identifier and MUST be a `file://` URI in the `2026-07-28` specification, the version that deprecates the Roots feature. Its `name` field is optional and gives a human-readable label for display. A client can expose more than one root:

```json
[
  {
    "uri": "file:///home/user/repos/frontend",
    "name": "Frontend Repository"
  },
  {
    "uri": "file:///home/user/repos/backend",
    "name": "Backend Repository"
  }
]
```